Commenting on a pull request, reading its diff and viewing it are the three GitHub CLI (`gh`) operations allowed to a Claude command that validates model names in the anthropics/claude-cookbooks repository. They appear as the Bash patterns `Bash(gh pr comment:*)`, `Bash(gh pr diff:*)` and `Bash(gh pr view:*)`, and nothing else is in the list. That list is the `allowed-tools` value of the `model-check` command, defined in `.claude/commands/model-check.md`.